A Claude-Agent token in a User-Agent header is meant to show that an Anthropic-hosted browser, driven by a hosted Claude agent, made the request. The token is not proof, because anyone can send the same header. Before concluding that such traffic is genuine, a website owner should confirm that it originated from one of the IP addresses listed under Claude-Agent at https://claude.com/.well-known/sail.